The scheduling engine at a freight rail firm is old, tangled and central to daily operations. Darnell, who leads the team maintaining it, wants the most careful automated look available at changes to that code. Waiting longer and paying more are acceptable to him.

Claude's Code Review has a setting for this: the Deep review level. Of the three levels that govern how thorough Code Review is (Quick, Standard and Deep), Deep is the most thorough pass. That thoroughness has two costs, according to Anthropic's changelog: Deep takes the longest, and it costs the most of the three. Standard is the default, so Deep has to be selected. Owners on Team and Enterprise accounts choose the level, so Darnell, or an Owner if he isn't one, selects Deep for the scheduling engine's repository in Code Review admin settings.